**Quartr in the Claude Marketplace**

Quartr is one of the plugins listed in the Claude marketplace on claude.com. Its listing carries an "Add to Claude" option and sums the plugin up in one line: "Financial data and AI infrastructure for company research."

The longer description is Quartr's account of itself. Quartr calls itself "the first-party data layer for institutional finance" and describes its scope as everything said and published by public companies. It makes two further claims about that material: that it is structured for AI, and that it is delivered in real time.

Six kinds of material are named in the listing. Earnings calls come first, and they are offered both live and historical. Transcripts follow, with speaker identification. The remaining four are slide presentations, filings, reports and event summaries. Quartr states that this material comes from public companies across 65+ markets.

On quality, the listing claims "best-in-class reliability and timeliness." That phrase is Quartr's own assessment of its service. The listing also names three uses for which it considers Quartr ideal. The first is financial research and the second is investment analysis. The third is building data-driven workflows on what the listing calls "institutional-grade public company data."

Taken together, the description ties Quartr to public companies at three points: in its scope, in its market coverage and in the data on which workflows are to be built.